**Deciding whether to run a custom tool call in Claude Managed Agents**

Not every custom tool call that a Claude Managed Agents session emits should be executed by your application. Some are cleared to run at once and need only a `user.custom_tool_result` afterwards. Others need a `user.tool_confirmation` first and may run only if you approved them. Denied ones get neither execution nor a result. The client tells these cases apart by reading one field on the `agent.custom_tool_use` event, `evaluated_permission`, where `allow` marks the first case and `ask` marks the second.